Autocomplete keeps coming up empty for a developer at a solar-panel installer. She wants her script to fetch a single pending quote-calculation job, finish it and exit, and she is typing `worker.run_one` in the hope that such a method exists.

`EnvironmentWorker`, the SDK class that executes tools for a `self_hosted` Claude Managed Agents environment, has no `run_one()`. Switching to `handle_item()` does not fill the gap, because that method services one work item that was already claimed and never polls the queue.

Claiming a work item happens through `.run()`, which loops until cancelled, or through the mid-level poller. For a one-job-then-exit design, she separates the two roles so that the item is claimed first and `handle_item()` then services it. A container launched by `ant beta:worker poll --on-work` follows this pattern, and inside it `handle_item()` needs no arguments.